**`perf_fields` and `prices`**

`perf_fields` and `prices` are optional keys of `_state.json`, the state and report config file in the `/claude-api hillclimb` workflow for improving a Claude-powered app against a fixed eval. `perf_fields` declares performance fields such as cost and latency, each shown here with an `id`, a `label` and a `unit`. `prices` maps a model name to its input rate (`in`) and output rate (`out`).

```json
{ "perf_fields": [
    {"id": "cost_usd",  "label": "Cost",    "unit": "$"},
    {"id": "latency_s", "label": "Latency", "unit": "s"}
  ],
  "prices": { "my-custom-model": {"in": 2.0, "out": 8.0} } }
```